**Taking inventory before approving an integration**

Hannah runs IT for a software agency and keeps a catalogue of every integration her engineers use. A team has asked to link Claude to its error tracker, and she wants the full set of actions written down.

The Sentry connector for Claude lists 20 tools on its Claude marketplace page:

```
whoami
find_organizations
find_teams
find_projects
find_issues
find_releases
find_tags
get_issue_details
get_event_attachment
update_issue
find_errors
find_transactions
create_team
create_project
update_project
create_dsn
find_dsns
analyze_issue_with_seer
search_docs
get_doc
```

Hannah can copy these 20 names into her catalogue exactly as shown. The listing gives the purpose of the Sentry connector as accessing Sentry context to debug applications faster, which she can record beside the tool names.